**Claude apps gateway pod crashes at boot with an OIDC discovery error, right after `config.load`. Where do I look?**

Look at the connection between the gateway and your identity provider (IdP). An OpenID Connect (OIDC) discovery error at that point has two causes: the address in `oidc.issuer` is unreachable, or its TLS certificate chain isn't trusted.

Check that the issuer is reachable from the pod itself, since that's where the Claude apps gateway runs, and that it serves `/.well-known/openid-configuration`. If the IdP's certificate comes from a private PKI, meaning your organization's own certificate authority, set `ca_cert_pem` under `oidc` (`oidc.ca_cert_pem`) in `gateway.yaml`.